The finance lead at a meal-kit company asks a developer how much last night's safety check of the menu-planning agents cost, and also asks him to clear a flagged session that everyone agrees was harmless. He has the `developer` role on their self-hosted Claude Managed Agents server and can do neither.

Risk detection, the feature that reviews sessions and flags risky ones, reserves four actions for the `admin` role: switching the feature on or off, choosing which agents it covers, viewing the cost of a check, and dismissing a session. Of these risk detection actions, people with the `developer` or `user` role get only one, which is running a check. An `admin` can run checks as well.

So the developer can start a fresh check himself, but both of the finance lead's requests have to go to an administrator.